The Permissions tab in the Claude Enterprise custom role editor sets each admin permission area to one of three levels. "No access" keeps the area out of the member's organization settings. "Can view" gives read-only access. "Can manage" gives full read and write access and includes view access. A level covers the whole area: a role receives all of View or all of Manage, and individual pages or settings can't be granted or restricted. These levels apply only to members whose role is set to "Custom."